A customer service lead learns that suspect brackets have already left the building. Some were delivered, some are on a truck, and some may be bolted into the buyer's product.

Three containment locations in the `ncr-writeup` skill, part of Anthropic's Claude for Manufacturing plugin, cover parts outside the plant, and each usually has immediate urgency. `installed_at_customer` is not visible in the plant's records at all, so the typical action is to ask the customer whether any parts have been installed or shipped on. For `at_customer`, the quantity comes from delivered shipment records in the ERP, not the `inventory` tab, and the typical action is to notify the customer and request quarantine of the receipt. For `in_transit`, it comes from ERP shipment records not yet delivered, and the typical action is to intercept at the carrier while the shipment is still the plant's to stop.